Every Monday, Priya edits a config file so her team's dashboard points at the newest edition of their slide-formatting skill. She wants the dashboard to pick up the most recent one without her help.

The Get Skill Version endpoint in the Claude API's beta Skills API handles this through its `version` path parameter. That string is either a version ID or the literal word `latest`, which selects the skill's most recent version:

```
GET /v1/skills/{skill_id}/versions/latest
```

To fetch one particular version, Priya puts its version ID in that position.

She needs to check one header first. Requests that carry the `skills-2025-10-02` beta header address versions by their Unix epoch timestamp instead, for example "1759178010641129". If her dashboard sends that header, the timestamp is the value that belongs in the `version` position.